**Q: Part of my revenue comes from subscriptions. Am I right that the content-strategy skill in Anthropic's Small Business plugin can factor that in through Stripe?**

Yes. The skill uses Stripe for subscription and recurring revenue, where the business has any. That data is useful for catching a pattern that one-time sales alone would miss: a product whose one-time sales are flat while its recurring base is growing. Spotting such a product changes both what the sales brief recommends promoting and how it recommends promoting it. Stripe sits alongside Shopify, which the skill uses for product-level detail such as per-SKU revenue, units and inventory.